A SOX control test calls for a larger sample when external auditors rely on management's testing, when the control is new and went untested in earlier periods, or when a deficiency was found in a prior period. The same holds when the account or process carries higher inherent risk, or when no other control addresses the same significant risk. Those five conditions are the factors increasing sample size named by the audit-support skill in Anthropic's finance plugin.